**Q: I'm brand new to Claude and want it to write our company newsletter. Is there something I need to set up first, or can I just ask?**

There is a setup step, because Claude needs access to your workspaces before it can build a digest of your company's news. Open Settings > Connectors, then find and enable three things: the Slack connector, the Google Drive integration and the Gmail integration. These are the required context for the task. With them enabled, Claude can read across your channels and pick out the updates worth including. After that, send your request with the week you want summarized and the channels or topics that matter most.